**Comparison: three agents on one issue tracker (Claude Managed Agents beta)**

A maintainer runs three agents against the same tracker, and they do not all start their sessions the same way. Claude Managed Agents offers two opening events. `user.define_outcome` attaches a task and a rubric so that the work is graded and revised, which suits a session with one deliverable such as an artifact, report, PR or dataset. Plain `user.message` suits conversation and streams of questions or requests.

**The answerer** replies to usage questions posted on issues. Wrong answers would mislead users, yet it still opens with `user.message`. A reply is not a deliverable, so the maintainer defines no outcome for each answer, adds no checker agents, and writes no client loop to re-check responses. The same holds for any Q&A, support or solver agent.

**The triager** files follow-up tickets, escalates urgent ones and closes resolved ones. Its work consists of changing records in an outside system, and that also means `user.message`, whether it runs on demand or on a schedule. Were it extended to produce a triage report as well, the artifact would decide the matter and the session would use an outcome.

**The fixer** opens one PR per issue. It handles many requests, but each becomes a deliverable of its own, so each session gets an outcome. The maintainer reuses a general description, "fixes the reported bug", which says nothing about the particular bug. The session's `initial_events` array therefore holds two events in a fixed order: first a `user.message` containing the bug report, and second the `user.define_outcome`.